The team behind a language tutoring app gets a Claude API 400 error saying that a thinking block "is bound to a different conversation." They suspect that two learners' chats got crossed, and they spend an afternoon inspecting session routing without finding a fault.

The wording misled them. In this error, "a different conversation" means different content before the thinking block. The error comes from the prefix check in preserved thinking, found on models such as `claude-haiku-5-5` and `claude-sonnet-5-6`, and that check doesn't compare sessions or users. It fails when something before the block changed after Claude produced it, or when a thinking block between others was left out or moved.

One learner in one session can therefore trigger it. The tutoring team should look for code that edits earlier content, and fix it by sending updates at the end of the conversation.